**Recording where a team stands on a security control**

A developer at a company that makes veterinary scheduling software keeps a spreadsheet of security checks. Each row has a status and a note, and she wonders whether her claude.ai organization has a built-in place for such records.

The Security posture page in claude.ai has attestations for this. An attestation records how the organization stands on a security control. Anthropic stores a control's latest attestation in two parts: its fields, such as the value and the time it was made, and its comment, which is the written answer saved with it.

The word "latest" matters for her spreadsheet habit. When someone attests again to the same control and the save is not refused, the earlier fields are replaced, and the comment is kept, replaced, or deleted.